A woman who manages the electric vehicle chargers across several hotel car parks wants to ask questions about them from inside Claude instead of switching between tools all day. Her chargers run on Monta. The Claude marketplace lists a plugin for this, called Monta, at claude.com/marketplace/plugins/monta. Its stated purpose is to operate EV charging infrastructure through the Monta API. The plugin works by connecting Claude to an MCP server that Monta itself hosts, and that connection is how Claude reaches her sites, charge points and charges. To start, she opens the listing, chooses "Add to Claude", and runs `/monta:setup` once the plugin is installed. She also needs Monta API credentials, a Client ID and a Client Secret, which she creates in Monta Hub.